**If my prompt already tells Opus 5 not to over-delegate, do I still need hard caps on subagents?**

Yes. In the Claude Agent SDK, a delegation instruction for Claude Opus 5 only steers Claude, whether it's the line the `claude_code` preset adds or the one from the Opus 5 prompting guide. The depth, concurrency and spend limits are different: Claude Code enforces them regardless of how Claude chooses to delegate. In TypeScript:

```typescript
options: {
  env: {
    ...process.env,
    CLAUDE_CODE_MAX_SUBAGENT_SPAWN_DEPTH: "1",
    CLAUDE_CODE_MAX_CONCURRENT_SUBAGENTS: "5",
  },
  maxBudgetUsd: 5,
}
```

Spread `process.env` because the TypeScript `env` option replaces the subprocess environment. Rely on these caps on TypeScript SDK v0.3.219 or Python SDK v0.2.127 and later; earlier releases lack some limits or default differently.